An engineering manager inherits a half-finished agent refactor from a colleague on leave and needs to know where work stopped and why each decision was made. The support-desk example plan in anthropics/single-agent-loop-kit shows how such a record is laid out. Every agent receives one verdict: main, merge, fold, as-tool or keep. Beside it sit a one-sentence reason, evidence taken from code lines or traces, and a confidence level.

Two status boxes track progress. In the example, dated 2026-10-08, both are ticked: the verdicts were agreed with the person at the end of step 0, and the main eval was agreed and the baseline measured at the end of step 1. A new session resumes at the first unticked status box, then at the first unticked item in the worklist of changes.